A salon booking bot appears to reserve a slot for a customer, yet the calendar stays empty. In the logs, the developer finds the booking call spelled out inside the reply text, and the same text is present in the history of every later turn. The bot uses Claude Opus 5 on the Claude API with thinking turned off.

Both observations match known behavior. Claude Opus 5, with thinking off, can write a tool call into its text. A call written there is never executed, and it remains in the conversation history for the turns that follow.

The fix is to move to adaptive thinking at a lower effort level. She removes the `thinking` field or sends `{"type": "adaptive"}`, then lowers `output_config.effort`, for example to `"low"`.